A product manager at a furniture retailer asks why display bugs keep reaching customers' phones even though her developers spend days on every page. She wants to understand how the work is normally done.

Anthropic's article "Build responsive web layouts" (October 10, 2025) describes the usual method as a loop. Most developers write base styles, add media queries (CSS rules that change styles at given screen widths) for common breakpoints, test manually across devices, fix what breaks, then repeat.

According to the article, the process works, but it consumes significant time and edge cases still slip through. Layout failures typically surface during late-stage testing or, worse, in production. The article gives one reason: predicting how flexbox, grid and media queries interact across the full spectrum of devices requires experience that takes years to develop.